Lucia, a consultant, keeps one client's LLM gateway address in that project's Claude Code settings. From agent view in that project she restarts a background session belonging to another folder, and it answers with "No LLM gateway".

The session didn't get the gateway's address, so its requests fail. The fix is to store the gateway where a respawned (restarted) session reads it. She adds `ANTHROPIC_BASE_URL`, along with its API key or token, to the `env` block of one of these files:

```text
~/.claude/settings.json
.claude/settings.local.json   (in the session's own project)
```

A respawned session reads both. With the values saved, she restarts the session from her shell, and the folder she runs it from doesn't matter:

```bash
claude respawn <id>
```

Before v2.1.302, this failure showed a sign-in error instead.